The last unexplained secret in a tabletop-miniatures shop's agent is sent by a sandbox script to a URL containing `/v1/claude_code/routines/`. It came from a design partner that the shop has already added to its trusted organizations, the list that lets another organization's credentials work in Claude Managed Agents (beta) sandboxes. The developer plans to fire one request to see whether it is live, then leave it alone.

Both halves of that plan are mistakes. The secret is a Claude Code routine token, and a valid request starts a run, so it must not be tested. Asking the routine's owner identifies its organization without a request. Trust doesn't cover it either: a routine token from a trusted organization still counts as another organization's key. A call that triggers a routine in another organization, trusted or not, has to be moved out of the `limited` cloud sandbox.